An analyst at an energy utility keeps learning about odd agent activity days later, by reading old records, and wants to see trouble while it is unfolding. Anthropic's Zero Trust guide for AI agents places this capability in the Advanced tier of action logging: real-time streaming to a SIEM, a centralized security monitoring system, with correlation capabilities. Logs are streamed to that central monitoring, agent activity is correlated with other security events, and alerts fire in real time on suspicious patterns. The guide says this visibility and correlation let an organization understand what is happening currently and identify trends, not only what has happened. The lower tiers supply comprehensive logs (Foundation) and immutable, integrity-verified trails (Enterprise), and Advanced builds on both.